Budget season at a public-transit ticketing company means a chart of Claude consumption and spending. The developer assigned to it must pick a data feed, and the choice depends on the kind of organization being charted.

A Claude Enterprise (claude.ai) organization can draw usage and cost reports from two places: the Usage and Cost Analytics API and the Claude Enterprise Analytics API. A Claude Console (Claude Platform) organization gets its reports through the Usage and Cost Analytics API.

If the chart covers only the company's Enterprise organization, either API is a candidate. If it must also include a Console organization used by the app team, the Usage and Cost Analytics API is the one that both types have. The two types still authenticate with different Admin API keys, so each organization is queried with its own key.